**What does the inquiry skill compare an incoming request against?**

The plant's capability profile. In step 1 of its bid/no-bid process, the `customer-inquiry-intake` skill in Anthropic's Claude for Manufacturing plugin checks the request against what the plant can actually build, and it takes that information from the profile captured when the plugin's `onboarding` skill was run. The profile covers five things: the materials the plant works in, its processes, its size envelope (the range of part sizes it can handle), its demonstrated tolerance capability, and the certifications it holds. If no profile exists, the manufacturability check cannot have run, and the recommendation has to state that it is constraint-free.